In the Claude Cookbook RAG guide published July 2, 2024, the recorded run compared an improved Retrieval Augmented Generation pipeline with a basic one. Average precision moved from 0.43 to 0.44, average recall from 0.66 to 0.69, and average F1 score from 0.52 to 0.54. The generator was Claude 3 Haiku and the judge was Claude 3.5 Sonnet. Anyone repeating the evaluation on current models should expect other absolute values.